**Where `max_characters` came from**

*Huge log files flood my context when Claude views them. Which text editor tool version lets me truncate, and is it a big rewrite?*

You want `text_editor_20250728`, which Anthropic released on July 28, 2025. That update fixed some issues and added an optional `max_characters` parameter, which controls truncation when Claude views large files. Apart from those changes, it was identical to the version before it, `text_editor_20250429`, so it was a small revision. The parameter goes in the tool definition, shown here as the `tools` argument of a Python SDK Messages API call:

```python
tools=[
    {
        "type": "text_editor_20250728",
        "name": "str_replace_based_edit_tool",
        "max_characters": 10000,
    }
]
```

Note that `max_characters` is compatible only with `text_editor_20250728` and later versions of the tool.